**Why a tenant may be read-only on the remote Microsoft 365 connector**

An organization that approved the remote Microsoft 365 connector early may find that Claude in Claude Desktop on 3P can read but cannot take write actions. Approval given before Anthropic introduced the write permissions does not cover them, so the tenant keeps read-only access until they are approved as well. Eight Microsoft Graph scopes make up that set: `Mail.Send`, `Mail.ReadWrite`, `MailboxSettings.ReadWrite`, `Calendars.ReadWrite`, `Files.ReadWrite.All`, `ChatMessage.Send`, `ChannelMessage.Send` and `Chat.Create`. The **Permissions** page of the **M365 MCP Server for Claude** app shows which scopes are approved.